**Advice Column: "Does Context Editing Change When We Change Platforms?"**

*A reader writes:* Our agent calls Claude through Microsoft Foundry and relies on context editing to drop stale tool results. A sister team builds on Google Cloud, and another on AWS. Can they use the feature too, and is it out of beta anywhere?

*Reply:* Both teams can use it. Context editing, which clears chosen content from a growing conversation, is offered through the Messages API on seven platforms, for all models. On the Google side these are Claude Models on Google Cloud (Anthropic managed) and Claude Models on Google Cloud (Google managed). On the Amazon side there are three: Claude Platform on AWS, Amazon Bedrock, and Amazon Bedrock (bedrock-runtime). The Claude API and your own Microsoft Foundry complete the list.

No platform has moved it out of beta. Context editing is in beta on every supporting platform and on every model, so switching either one does not change the status.

That status explains the header the feature requires. Beta headers are how Claude Platform developers reach experimental features and new model capabilities that have not yet joined the standard API. For context editing, the required one is `context-management-2025-06-27`.

Your colleagues may also ask how the edits are handled. The two server-side edits are tool use clearing, which your agent uses, and thinking clearing, which manages thinking blocks from earlier turns. Both are applied in real time. This is the detail attached to the feature's eligibility for zero data retention, an eligibility that carries restrictions for Covered Models.